# Troubleshooting an agent after switching it to Claude Opus 5.6

These entries cover Messages API agents that call tools.

## A long turn is cut off

**Likely cause:** `max_tokens` is too low. Thinking on Claude Opus 5.6 counts toward that limit. The parameter is `maxTokens` in Java and PHP and `MaxTokens` in C# and Go.

**Fix:** Begin with 128,000 for agentic coding or 64,000 for other work at `xhigh` or `max` effort. Limits that large call for streaming the response.

## A 400 error follows a round of tool calls

**Likely cause:** The previous response called server tools and client tools together, and your reply included something besides tool results. Claude Opus 5.6 produces these combined calls more often than Claude Opus 5.5, so a flaw in the tool loop can show up more after the switch.

**Fix:** Answer such a response with `tool_result` blocks and nothing else.

## Tools run before any plan appears

**Likely cause:** Compared with Claude Opus 5.5, Claude Opus 5.6 can begin calling tools without first stating a plan.

**Fix:** Review the prompt and steer the behavior there.

## Answers are shorter, or research involves more reading

**Likely cause:** Claude Opus 5.6 writes more concisely than Claude Opus 5.5 and can read more on research tasks.

**Fix:** Revisit your prompts with both differences in mind.

## Time estimates don't fit your team

**Likely cause:** An estimate from Claude Opus 5.6 usually assumes that the model itself performs the work.

**Fix:** When people will carry out the task, state that in the prompt.